Suppose a Claude Enterprise member set to "Custom" holds two custom roles, and only one of them grants web search. Provided web search is enabled for the organization, the member has it, because a single granting role suffices. They would still go without it if they switched it off in their own settings. These two steps are the custom role permissions level and the user-level setting in the feature access precedence chain.